How long should a worksheet be? Long enough, and no longer, that a typical student can finish it within the minutes given to the phase of the lesson that uses it. The amount of student work is tied to the class period. This workload rule is one of the hard requirements in `references/output.md`, which the `k12-lesson-plan-creation` skill for Claude for Teachers loads before making any document.